An operations head at an injury practice must show the partners numbers before they approve a drafting tool. Anthropic's case study of EvenUp, whose platform runs on Claude models, supplies several. Documents that took 8 to 15 hours of skilled work per case were drafted in minutes. Settlement offers rose 300% for firms presenting the full damages picture with cited evidence. Case discovery response time fell from 5 hours to 30 minutes, and drafts showed 16% greater completeness with fewer missing records. At a national personal injury firm, a lead case manager said they were "seeing demand output that is 3x over what we've produced internally." When presenting these, the operations head should keep the condition on the 300% figure and attribute the 3x figure to that case manager.